**Reading earlier messages while Claude is still working**

You can scroll back through a Claude Code conversation while output keeps streaming and not lose your place, provided you are in fullscreen rendering (a research preview, enabled with `/tui fullscreen`). Incoming text won't drag the view to the end, and neither will the moment the response completes. This happens because any upward scroll suspends auto-follow, the behavior that otherwise tracks the newest output at the bottom.